**Building an admin screen that lists agents from Claude Managed Agents by a friendly name. Does the grant give me one, and can it be my lookup key?**

The `nickname` claim holds the agent's name, such as "Ticket triage", in a workload authorization grant (beta, available by request), the JWT that Anthropic sends to your token endpoint. Plan for three properties:

- The customer sets it, not Anthropic.
- It is truncated to 64 characters, so longer names arrive cut short.
- It might be absent, so your screen needs a fallback.

Showing it as a label is fine, but don't use `nickname` for authorization. Identify an agent by the combination of the `iss` and `sub` claims.